Promotion and demotion are the two moves by which the memory-management skill in Anthropic's productivity plugin (anthropics/knowledge-work-plugins) manages CLAUDE.md, the short working-memory file. Claude is to promote a term or person into CLAUDE.md when it is used frequently or is part of active work. It is to demote an item so that it lives solely in the `memory/` directory when a project is completed, a person is no longer a frequent contact, or a term is rarely used. The skill says this keeps CLAUDE.md fresh and relevant.